**Why a checksum is null on a Claude Code onboarding guide event**

A deleted Claude Code team onboarding guide has no content after the change, and its compliance record shows null for the after-change checksum, `new_checksum`. A guide that did not exist beforehand has no earlier content, so the before-change checksum, `previous_checksum`, is the one set to null. These two optional fields describe guide content on the Claude Compliance API activity `claude_code_team_onboarding_guide_updated`, listed by `GET /v1/compliance/activities`.